# Configuration review: a draft Google Cloud connection for Claude Tag

An admin shared these planned values for Claude Tag's **Connect a Google Cloud identity** dialog, which lets Claude call Google APIs with a federated identity:

```text
Allowed Google hosts: *.storage.googleapis.com, clients6.google.com
Block requests that mint new credentials: selected
Attribute condition checkbox: select now, tighten the provider later
Note: the block also screens MCP tool calls
```

**1. The storage wildcard.** A leftmost wildcard matches any subdomain and leaves out the name itself. If Claude calls `storage.googleapis.com`, list that host. The list can be changed afterward through **Edit connection**, opened from the connection's row on the **Claude's connectors** tab.

**2. The second host.** Entries must be `googleapis.com`, one of its subdomains, or a subdomain of `clients6.google.com`. The bare `clients6.google.com` fits none of those. Also consider, before settling the list, that Google API hosts serve every Google Cloud project.

**3. The confirmation.** **The provider's attribute condition requires the subject prefix shown above** unlocks the **Connect identity** button, but select it only once the statement is true. The attribute condition decides which tokens the pool accepts. It must pin `assertion.sub` to one or more full subjects under the **Subject prefix**, `wimse://identity.anthropic.com/org/<your organization ID>/agent/`. The minimum is pinning `assertion.sub` to that prefix or, where it is mapped, `attribute.org` to the organization ID. Fix the provider first.

**4. The note.** It overstates the block. Requests to a list of services that deal in credentials are refused outright, while on other services tool calls to Google's Model Context Protocol (MCP) endpoints go unchecked. Should Claude need a refused service, the checkbox has to be cleared, and IAM grants become the thing to rely on.